When a Google Cloud workload cannot exchange its identity token for a Claude API access token under Workload Identity Federation, check whether the token carries an `email` claim. Its absence explains these failures more often than any other cause on the Google side. The claim holds the service account's address, which the federation rule should match along with `sub`. The fix is to ask the metadata server for the token with `format=full`:

```bash
curl -sS -H "Metadata-Flavor: Google" \
  "http://metadata.google.internal/computeMetadata/v1/instance/service-accounts/default/identity?audience=https://api.anthropic.com&format=full"
```